**Are we missing anything by staying on the old setup?**

*"Our Team org left Chat and Cowork unified off because folks are comfortable with how things work. Will the separate chat and Cowork apps keep getting improvements in the meantime?"*

Mostly not. The separate chat and Cowork experience isn't planned to get new features, with one exception: new model launches. Other new features are planned only for the unified Claude experience, where chat and Cowork share one conversation.

For that reason, Anthropic recommends that Team organizations with Chat and Cowork unified turned off switch it on before February 1, 2027, the date the separate experience ends for organizations without zero data retention. An Owner or Primary Owner can do this in Organization settings > Capabilities.